**Open skills and "suggest a skill" at Brainlabs**

Brainlabs, a media agency using Claude Cowork, made every skill in its library open to the whole company. A skill is a custom extension of Claude's capabilities. CTO Ben Vincent said in Anthropic's case study, "Anyone in the company can go in and read the details of any skill." Brainlabs also created a "suggest a skill" process that lets any employee propose a new automation without going through engineering, and it set the quality bar with an org-wide skills guideline.